**A teammate told me that in auto mode, any hook that edits tool input gets its call rejected. Is that true for my shell script that rewrites Bash commands?**

That claim is too broad. In Claude Code's auto mode, a `command` hook defined in settings or in a plugin's hooks file can change calls to Bash, PowerShell, Monitor, Edit, Write, and NotebookEdit without triggering the denial "a hook changed this call's input after auto mode reviewed it". This holds in the sessions that show that text: interactive terminal and VS Code sessions on a direct connection to the Anthropic API.

It isn't a guarantee. The denial can still show up, for example when any hook changed an earlier call in the same Claude response, or when a Bash command asks to run outside the sandbox.